# Readiness guide: is your product prepared for Linked billing?

Linked billing, in beta on the Claude API, lets customers pay for the Claude usage in your product. Work through these decisions when planning an integration.

**Can you tolerate change?** The feature relies on Claude Platform OAuth, prerelease software offered as a Beta Service. It might not suit production use, and endpoints, parameters, and behavior may shift while the beta lasts.

**Is your model covered?** The supported models are `claude-fable-5-2`, `claude-mythos-5-2`, `claude-fable-5-1`, `claude-mythos-5-1`, `claude-fable-5`, `claude-mythos-5`, `claude-mythos-preview`, `claude-opus-5-6`, `claude-opus-5-5`, `claude-opus-5`, `claude-sonnet-5-6`, `claude-sonnet-5-5`, `claude-sonnet-5`, `claude-haiku-5-5`, `claude-haiku-4-5-20251001`, `claude-opus-4-8`, `claude-opus-4-7`, `claude-opus-4-6`, `claude-sonnet-4-6`, and `claude-opus-4-5-20251101`.

**What will vouch for your back end?** You need an identity provider of your own, which issues short-lived tokens for Workload Identity Federation. An unlisted provider still works if it is an OpenID Connect provider, because you can register it as a federation issuer.

**Can you configure that provider's tokens?** On the OAuth app's **Client authentication** tab in the Claude Console, you select the **Identity provider** (AWS, Google Cloud, and Kubernetes are examples, or use **Register a new issuer**). You then describe acceptable tokens with a **Subject pattern** for `sub` or with claim conditions in **Advanced match options**. Saving displays an **Expected audience**, and the `aud` claim of the back end's client assertions, the JWTs that authenticate it to `auth.claude.com`, must equal that value exactly.

**What marks setup as finished?** The app holds a client ID, client authentication, an operator service account, and a default workspace, and you have made your choice about refresh tokens.